An IT administrator at a machine shop has a maintenance export and wonders whether its times can be compared with those from the ERP. The time interview in the Claude for Manufacturing plugin's `onboarding` skill gives a practical test: open one file and see whether the timestamp has an offset or a zone suffix on it. If it has neither, it is a bare local time, which the plugin's `time-config.md` file calls "naive." A naive timestamp cannot be safely compared to anything until its zone is declared. The outcome depends on that declaration. A naive source with a declared zone is workable, while a naive source with an undeclared zone is a blocking gap.